A product owner at a freight booking company, Anjali, hears from customers that their AI agents struggle with the company's API. Some pick the wrong call, and others stall after an error. She wants a measurement of the problem before she asks the team to fix anything.

The Postman plugin for Claude includes ai-readiness for this case. It is meant for assessing or improving how well AI agents can do three things with an API: discover it, call it, and recover from errors. It works by scoring something the team already has, either an existing Postman collection or an OpenAPI spec. Anjali's team keeps an OpenAPI spec for the booking API, so that file is what ai-readiness would score. A team that has a Postman collection can have the collection scored.